Asking an AI model for counterarguments or for accuracy, wording a request in neutral and fact-seeking terms, putting a question a different way, and opening a fresh conversation all serve one purpose: moving the model back toward factual answers. None of them is guaranteed to work. Anthropic, the maker of Claude, recommends trying them when replies seem sycophantic, meaning the model appears to be telling you what it thinks you want to hear.